Showing a server's name and version to a user, writing them to a log, or consulting them while debugging are the purposes for which a Model Context Protocol (MCP) server describes itself in a result under version 2026-07-28. Changing client behavior based on that description, or resting a security decision on it, is something clients SHOULD NOT do. The server supplies the description itself and the protocol performs no verification. These limits apply to the `_meta` key `io.modelcontextprotocol/serverInfo`.